**Wouldn't risk detection at least email us the high-risk sessions it found before it ran out of budget? We heard nothing today.**

It wouldn't. On a self-hosted Claude Managed Agents server, a check that reaches the daily spend limit sends no email. The evidence is on the risk detection page, which says "Risk detection limit reached" and can also show **Couldn't check any sessions**.

The limit resets at 12:00 AM UTC. Once that time passes, click **Run check** or let the daily check run. Only a daily check that finds new high-risk sessions sends an email about flagged sessions.

If you keep hitting the limit, ask an administrator to select fewer agents, which is the way to stay under it.